**Q: Claude Code used to suggest plan mode on nearly every bigger task I gave it, and now it often just gets going. Did something change?**

Yes. Claude Code 2.1.345, released December 10, 2026, changed plan mode in two ways. Claude began suggesting plan mode only when the right approach to a task is unclear, so a request with an obvious path may go ahead with no suggestion at all. That release also left it to Claude to decide whether to use the Explore and Plan agents, so you may see plan mode proceed without them. To confirm that your install is 2.1.345 or later, run:

```
claude --version
```